Omar, who maintains a small integration, had a list of four things to bring to the Model Context Protocol (MCP) project: a quick question for another contributor, a long design idea, a clear bug, and a suspected security hole. He was about to paste everything into one message.

SEP-994 (created 2025-07-17), the MCP proposal on communication practices, names three primary channels. Discord handles real-time or ad-hoc discussion among contributors, so the quick question goes there. GitHub Discussions are for structured, longer-form discussion, which suits the design idea. GitHub Issues hold actionable tasks, bug reports and feature requests, so the bug belongs there. The suspected hole goes to none of these by the ordinary route: security-sensitive issues follow a separate process, defined in the project's `SECURITY.md`.